Subscribers on Pro, Max, and Ultra plans, along with those on eligible Team and Enterprise plans, were the groups receiving a rollout described in the Claude changelog on Dec 18, 2026. One limit applies to Team and Enterprise plans: the cloud browser is not part of them. The feature being rolled out was the secure form in which users enter PINs and API keys during Claude browser tasks, in place of the chat.